Inside a locked-down container, a data engineer named Wen uses Claude Code all day without trouble. The one thing that fails is asking Claude Code to look up its own documentation. Her container's allowlist has the API and sign-in hosts and little else.

The missing entry is `code.claude.com`. Claude Code reaches this host for documentation lookups made by its built-in claude-code-guide agent and by pre-approved requests from the WebFetch tool, which fetches web content.

Blocking `code.claude.com` affects documentation lookups only, which is why the rest of Wen's work carries on normally. To get the lookups working, she adds `code.claude.com` to the container's proxy configuration and firewall rules. A team that can do without documentation lookups can leave the host blocked with no other effect on Claude Code.